Thirty designs is the threshold: once a campaign's projected Canva total goes above it, Claude is told to recommend one candidate design per row from the outset, on the grounds that large campaigns run out of headroom fast. The choice stays with the owner, who may pick 1, 2 or 3 candidates per row before Stage 1, with the words "single candidate" selecting 1. Whatever is picked holds for the whole session. These rules come from canva-creator, a skill in Anthropic's small-business plugin.